Marisol coordinates volunteers for a food bank, and her nephew has set up a Claude agent for her on Amazon Bedrock. She asks him for one baseline rule on whether the agent's tool calls run straight away or pause for approval, so that he does not have to repeat it tool by tool.

He manages the agent with the `anthropic_beta_bedrock_agent` resource of the Anthropic Terraform provider. There, `tools.agent_toolset_20260401.default_config.permission_policy` is the default permission policy for tools, and it controls whether tool calls are auto-approved or require confirmation. It offers three optional nested attributes, named `always_allow`, `always_ask` and `auto`.

He places the choice in the toolset's default configuration:

```terraform
tools = [{
  agent_toolset_20260401 = {
    default_config = {
      permission_policy = { always_ask = {} }
    }
  }
}]
```